Kenji teaches an evening course in interface design and is considering letting students look up design examples from within Claude. Before he writes the handout, he wants to list precisely which functions the integration makes available.

The integration is the Mobbin connector in the Claude marketplace. It connects Claude with Mobbin, a platform of UI (user interface) and UX (user experience) design references for mobile apps, web apps and websites. The connector provides three tools:

- `search_flows`
- `search_screens`
- `search_sections`

All three names begin with `search_`, followed by flows, screens or sections. The connector's stated purpose is to help users better research and explore UI and UX design ideas. Kenji can copy these three identifiers into his handout as the tools that the Mobbin connector offers.